# Lecture Notes: What Prompt Caching Does for an Agent Loop on the Claude API

Picture a coding agent on the Claude API that has reached its thirtieth turn. The request that it sends at that point holds more than the newest message. It carries the system prompt, the tool definitions and all twenty-nine earlier turns, and the request after it will carry all of that again plus one more turn.

**Consequence 1: length is expensive.** Because the whole growing conversation goes out on every turn, early content is sent over and over. In a task of 40 turns, the first turn is sent 40 times. Summed across the task, cost rises with roughly the square of the number of turns.

**Consequence 2: the price of repeated input is a lever.** Prompt caching works on that price. Each request still contains the full conversation, but the part that is already cached is billed at the model's cache-read rate instead of the base input rate.

**Consequence 3: caching comes before everything else.** Cheaper resent input takes nothing away from the quality of the output. For that reason caching is the first cost lever to apply, and it stays enabled permanently, whatever levers follow it.

**A caution on placement.** The `cache_control` markers, also called breakpoints, should not be dropped into a request by guesswork. A deliberate design does four things:

1. It respects the prefix-match invariant, under which dynamic content above a breakpoint breaks the cache.
2. It classifies each input by how stable it is across requests.
3. It places markers according to established breakpoint patterns.
4. It checks the result against known caching anti-patterns.